Wall-E is Eve Legal's internal, Claude-powered developer productivity system. It is part of how Eve, a platform for plaintiff law firms, builds Claude Code into every engineering workflow. When a support ticket or production incident hits Slack, Wall-E spins up an isolated environment where Claude agent loops debug the issue and open a merge request. Anthropic's case study says that this cut engineering triage from three to four hours down to minutes.